Roughly 48,000 lines across 271 files were merged in eight stacked pull requests, a split made on purpose so reviewers could examine every layer separately instead of facing "one unreviewable blob." Before that came an exploratory session in which Fable ran parallel agents, leaving the largest transcript anyone at the company has on disk. League CEO Dan Galperin gave Anthropic these details about how the healthcare software company built its system for automatically rewriting failing AI agents' prompts.